**Files and shell state can shift before an approved call runs**

A file can be rewritten, the shell can move to another working directory, or an environment variable can take a new value in the time between a call asking for confirmation and your answer. Other calls make these changes while the first one waits. An approved command may then read something different from what existed when it was proposed. The reason lies in how confirmation works for async tools (script-made tool calls) in the Claude Managed Agents beta, header `managed-agents-2026-04-01`: you approve the input of the call, and that approval doesn't extend to the files or shell state it reads.